**Does deferring work the same way for Anthropic's computer use and browser use toolsets as for my own tools? I was going to add the flag at the top of the entry.**

It works differently, and the Claude API rejects a request that sets `defer_loading` at the entry level of `computer_toolset_20260801` or `browser_toolset_20260801`. For these toolsets, the flag is set for each member tool inside the entry's `configs` object.

A toolset is deferred and expanded as one unit, which has two consequences. First, `defer_loading` must resolve to the same value on every enabled member, so a mix of deferred and loaded members isn't possible. Second, when Claude finds the toolset through tool search (available on Claude 4.5 and later models), all enabled members load at once.